**Finding which processes Claude Desktop runs for a user on a remote machine**

To see what a user's Claude Desktop SSH sessions have running on a Linux or macOS remote machine, search the process list for the folder where Desktop installs Claude Code and its `server` helper by default. A line with a version like `2.1.321-3fb3e65` marks Claude Code on Linux, while a path under `ccd-cli/` marks it on macOS. The search is done while logged in to the remote machine as that user, with this command:

```bash
pgrep -fl "$HOME/.claude/remote/"
```